On-demand compaction, a Claude API beta requested with `"compaction": {"type": "summarize"}` and the `compact-2026-09-04` header, expects the conversation's usual system prompt and tools on the summary request. Send the same ones used for every other turn. The summarization call reads the tool definitions, yet it never runs any tool. A conversation that has no system prompt and no tools simply sends neither.